# Limiting what an agent can reach: settings and policy in the Claude Agent SDK for TypeScript

A host is the application that embeds the Claude Agent SDK for TypeScript and starts Claude Code sessions. The SDK's `Settings` type describes the settings available to those sessions, and several releases extended it with permission-related keys.

| Key | Added to `Settings` in |
|---|---|
| `autoMode` | 0.3.312 |
| `skipAutoPermissionPrompt` | 0.3.312 |
| `useAutoModeDuringPlan` | 0.3.312 |
| `permissions.disableAutoMode` | 0.3.312 |
| `permissions.blockWritesOutsideWorkingDirectories` | 0.3.314 |
| `permissions.blockReadsExemptPaths` | 0.3.316 |

The last key creates exceptions to a read restriction. When `blockReadsOutsideWorkingDirectories` is in force, the paths named in `permissions.blockReadsExemptPaths` are let through, yet they do not become working directories. Its origin matters: the value is read from only two places, the `--settings` flag and the settings that the host sends.

A sandbox is another boundary. When a session requires one and it cannot run, Claude Code writes a result whose `startup_failure_reason` is `sandbox_required_unavailable`, a value that version 0.3.314 added.

Organization policy can also override what a host configures. An SDK MCP server is a Model Context Protocol tool server that the host supplies through the SDK. Version 0.3.321 changed how one named `claude-in-chrome` is treated: it follows the organization's Claude in Chrome policy. Where that policy denies Claude in Chrome, the server is not connected, even though the host supplied it. A developer whose `claude-in-chrome` server never connects on 0.3.321 or later should check the organization's policy.